Does the long-document path need its own model settings? A developer on a warehouse-sublease marketplace asks this while adding meta-summarization (summarize chunks, then combine them) to a Python service on the Claude API.

Anthropic's example keeps one set. `summarize_long_document()` builds on the single-pass `summarize_document()`, which sends one text and a list of details to Claude and returns the summary. It calls that function once per chunk:

```python
def chunk_text(text, chunk_size=20000):
    return [text[i : i + chunk_size] for i in range(0, len(text), chunk_size)]


def summarize_long_document(
    text, details_to_extract, model="claude-opus-5-6", max_tokens=16000
):
    chunk_summaries = [
        summarize_document(
            chunk, details_to_extract, model=model, max_tokens=max_tokens
        )
        for chunk in chunk_text(text)
    ]
    # build the combining prompt, then call client.messages.create
    # with the same model and max_tokens
```

The `model` argument (default `"claude-opus-5-6"`) and `max_tokens` (default 16000) are passed to every chunk call and reused in the final combining call. Changing either argument on `summarize_long_document()` therefore changes all of the requests at once.